**`/content`: the archive behind a flagged plugin**

`/content`, appended to a version's path in the Plugins API, returns that version's files as an archive. In a Claude Enterprise security inventory, the job requests it for the served version of each flagged plugin so that reviewers can examine the files. A version's files never change, which allows skipping one that was already reviewed. The exception is a version whose `content_scan` (its scan result) has changed since that review.

```
GET /v1/organizations/plugins/{plugin_id}/versions/{served_version_id}/content
```